Five error codes are defined for text editor code execution tool results in the Claude Messages API. One is `"file_not_found"`. The remaining four, `"execution_time_exceeded"`, `"too_many_requests"`, `"unavailable"` and `"invalid_tool_input"`, also appear among the values of `BashCodeExecutionToolResultErrorCode`. For the text editor, the type that lists the five codes is `TextEditorCodeExecutionToolResultErrorCode`.